**Will the agent forget what it already looked up?**

A developer of a legal-research assistant wants to drop old search output from the conversation, but he worries that the agent will lose track of which searches it ran.

Tool-result clearing in the Claude API keeps that record. A tool call appears as a pair: a `tool_use` block holding the tool name and input, followed by a `tool_result` block holding the response. Clearing replaces old `tool_result` blocks with a short placeholder string and leaves the preceding `tool_use` block in place. In a simple demo implementation, a cleared file read looks like this:

```
[tool_use]  read_file(/research/celegans_review.md)
[tool_result] '[cleared to save context]'
```

The model still sees that it made the call and with what input, while the bulky response body is gone. The native form is the `clear_tool_uses_20250919` context edit.